**My app is built on the Agent SDK, and a tool result says the MCP server is disabled and to re-enable it via `/mcp`. How do I do that from code?**

The Agent SDK has a method for turning an MCP server back on, and its name depends on the language.

In TypeScript, call `toggleMcpServer()` with `enabled` set to `true`. In Python, call `toggle_mcp_server()` with `enabled` set to `True`.

The message you saw, `MCP server "<name>" is disabled — re-enable it via /mcp to use its tools`, means Claude called a tool on a server that was turned off. No connection to the server was made and the tool didn't run. If your application turned the server off deliberately, no action is needed.